**Q: My verification skill works nicely on my laptop. I'm guessing I could run those same Claude Code checks on every pull request too. Can I?**

You can, through GitHub Actions. Define a job that invokes Claude with a verification skill, and the same checks you run locally fire on every push or PR. A verification skill is a Claude Code skill containing checks that Claude runs on its work, fixing what fails. Delba de Oliveira listed GitHub Actions among the common features and approaches for verification loops in the July 22, 2026 article "Building verification loops in Claude Code with skills."